The `expiresInSeconds` argument accepts a whole number between 3,600 (1 hour) and 7,776,000 (90 days) when a file is uploaded with `$client->files->upload()` in the Anthropic PHP SDK, 0.43.0 or later with no beta header. The Claude Files API counts that many seconds from the moment of upload to decide when the file expires. The value is fixed at upload and cannot be changed afterward. Expiry is also not a guaranteed-deletion control.

```php
use Anthropic\Core\FileParam;

$file = $client->files->upload(
    file: FileParam::fromString($content, 'draft.txt', contentType: 'text/plain'),
    expiresInSeconds: 3600,
);
```